**Moving workflows out of `SKILL.md`**

Splitting workflows into their own files is a technique to consider when authoring Agent Skills on Claude Platform. A workflow is a sequence of steps that Claude follows for a task. The technique applies once workflows become large or complicated and contain many steps. It has two parts: push the workflows into separate files, and tell Claude to read the appropriate file based on the current task. Claude reads a Skill's additional files only as needed, beyond the main `SKILL.md` instructions.